**About a dime per pass, reported run by run**

Roughly a dime of API usage is the typical spend for working through all the live runs in one particular Claude Agent SDK notebook, and its cron companion script lands in the same range. There is no need to estimate afterward, because every run reports what it cost in its own summary line. The notebook in question is the Claude Cookbook's Python recipe "Build a scheduled repository reviewer", and the script is `scheduled_review.py`.